On the receive side, `/ip-legal:cease-desist` (a skill in the ip-legal plugin of Anthropic's claude-for-legal repository) triages an incoming cease-and-desist letter without deciding its merit definitively. The triage rating it gives, one of substantial, debatable, weak or frivolous, is a structured read for routing; a formal merit opinion lives with counsel. The skill also does not validate the law the sender cites. It flags that law for the user and does not autonomously call a claim valid or invalid.